**Filtering External Storage by user profile**

Finding only the External Storage bound to particular user profiles takes a list of up to 10 profile IDs (`uprof_...`), with duplicates counted. Two empty cases behave differently. A list containing an empty entry picks up storage that has no user profile bound to it, but a list with no entries returns no storage at all. In the Anthropic Terraform provider, this filter is the `user_profile_ids` argument of `anthropic_beta_external_storages`.

```hcl
data "anthropic_beta_external_storages" "unbound" {
  user_profile_ids = [""] # storage bound to no user profile
}
```